**Who supplies the verdicts in Inference hooks**

Somebody has to answer allow or deny when Claude Enterprise holds a prompt or tool call for inspection, and that job falls to an AI security server that the organization chooses. Its builder learns the schema of incoming requests and the schema of verdicts, verifies request signatures, and accounts for operational semantics. Rotating the signing secret shows why the details matter: the cutover is immediate, yet requests signed with the previous secret can still arrive briefly afterward. Building such a server is what developing an Inference hooks integration means, and the feature is available only to Claude Enterprise organizations.